Hana runs the cloud platform at a logistics company whose models are served through Google's Vertex AI. Her analysts want the AI assistant in their spreadsheets, documents and slides, and she needs the file that points it at her project.

That file is the Claude Office add-in manifest, and Anthropic's `claude-for-msft-365-install` plugin builds it with `build-manifest.mjs`. The host argument `office` covers Excel, Word and PowerPoint together. After it come the output filename and her configuration as `key=value` arguments:

```bash
node "${CLAUDE_PLUGIN_ROOT}/scripts/build-manifest.mjs" office manifest.xml \
  gcp_project_id=<value> \
  gcp_region=<value> \
  auto_connect=0 \
  ...
```

`gcp_project_id` and `gcp_region` are two of the Vertex keys, and the `...` stands for whatever other keys her setup needs. With `auto_connect=0`, users see a prefilled connection form first and connect with one click, where the default would send them straight into chat.